Passing a meeting password when joining through the Zoom Meeting SDK for Web depends on getting one letter's case right. When the join call is `client.join()` in the embeddable Component View, the key is written entirely in lowercase as `password`. When it is `ZoomMtg.join()` in the full-page Client View, the W is capitalized, giving `passWord`. The Zoom plugin's `zoom-meeting-sdk-web` skill lists password spelling among the things to check for join errors.

```javascript
await client.join({ signature, sdkKey, meetingNumber, userName, password });
```